**Worked example: from first question to API key**

Suppose a founder wants an agent that writes a weekly summary of industry news. She starts Claude Code in Anthropic's launch-your-agent repository and types:

```
/launch-your-agent
```

The skill, which builds agents on Claude Managed Agents, directs Claude to greet her warmly, offer 2–3 examples and pose an open question. She describes the summary in her own words before Claude begins to steer, and questions about boundaries arise only where the context calls for them.

During the interview she supplies three past summaries with their inputs. These become eval cases in `evals/`. The first one is assigned as the input for v0, the initial launched version, and the other two are held back.

Claude then reads the design back to her as a brief in three parts: a table of the primitives in use, a v1/v2 section for later features, and an eval table. She approves it via AskUserQuestion. The moment she does, `agent-overview.html` is generated and opened, which gives her a page to study while the build sheet and other files are written.

Launching requires her API key. Claude checks her shell environment first, and had the key been set there it would have skipped the request altogether. It is absent, so Claude pre-creates `my-agent/.env` with chmod 600 and gives her the file's absolute path. She pastes the key into the file, since the skill rules out pasting it into the chat.